In some Claude Team and Enterprise organizations, a person who asks to join gets in with no admin review and lands in the lowest seat tier that is available. The organization is billed as soon as that person joins. Having no free seats does not block the join, because billing auto-expands and a new seat is bought right away. This behavior comes from setting New member approval, found under User provisioning in Organization settings > Organization and access, to "Approve automatically."